**Creating, reading, changing and listing external keys in Python**

External keys use two URL shapes in the Anthropic Python SDK's beta organization methods. On the collection path /v1/organizations/external_keys, POST creates a key and GET lists keys as a `SyncPageCursor[BetaExternalKey]`. On the path that ends in {external_key_id}, GET reads one key and POST modifies it. Creation, reading and modification each hand back a `BetaExternalKey`. These operations are the `create`, `list`, `retrieve` and `update` methods of `client.beta.organization.external_keys`.

```python
created = client.beta.organization.external_keys.create(**params)
listed = client.beta.organization.external_keys.list(**params)
found = client.beta.organization.external_keys.retrieve(external_key_id)
changed = client.beta.organization.external_keys.update(external_key_id, **params)
```